**Reading session cost and plan rate-limit data from a query (Claude Agent SDK, TypeScript)**

Structured session cost, plan rate-limit and local usage-behaviors data became available from `Query` in release 0.3.169 of the Claude Agent SDK for TypeScript. The method that returns it shipped as experimental, which means that it may change and is not yet something to depend on. That caution is built into its name, `usage_EXPERIMENTAL_MAY_CHANGE_DO_NOT_RELY_ON_THIS_API_YET()`.